An operations director, the Primary Owner of a Claude Team plan organization, wants a clean slate after a reorganization. His plan is to switch off what Claude remembers for everyone, wait a week, and switch it on again.

Nothing would be cleared that way. On Team and Enterprise plans, turning memory off in Organization settings > Capabilities doesn't delete existing memory entries, and Claude can use them again once an owner turns memory back on. The entries also remain in data exports. During the off period, users can't view or delete their entries in Settings, so his week would block the cleanup. Members delete individual memories while memory is on, so he should leave it on and ask them to remove outdated entries. A custom data retention period that covers chats still applies while memory is off.